"Verification After Fixes" is Step 7, the final step of the Debugging Guide in the archived repository anthropics/riv2025-long-horizon-coding-agent-demo. It opens with the instruction "Never assume a fix worked" and gives the demo's coding agent six actions in order:

1. Remove or comment debug logs
2. Test the specific issue
3. Test related functionality
4. Check for side effects
5. Run integration tests
6. Commit the working solution